# Audit checklist for `aws-external-anthropic` IAM policies

Run these five checks on any AWS IAM policy that governs Claude Platform on AWS.

1. **Look for the suffix pattern `aws-external-anthropic:*File`.** IAM ignores case when matching actions, and "Profile" ends in "file". The pattern therefore sweeps in `CreateUserProfile`, `GetUserProfile`, `UpdateUserProfile` and `DeleteUserProfile`, while missing `ListFiles`. Where only Files API actions are meant, replace it with `CreateFile`, `GetFile`, `ListFiles` and `DeleteFile`.

2. **Compare each `Resource` with its actions.** Account-scoped actions are not granted by a workspace ARN. Confirm that statements for user profile actions, external encryption key actions, `ListComplianceActivities` and Safety Cases actions use `Resource: "*"`.

3. **Test claims that a role cannot remove workspaces.** Denying `Delete*` does not achieve that, since workspaces are archived and never hard-deleted. A complete write block for `/v1/organizations/workspaces` names `CreateWorkspace`, `UpdateWorkspace` and `ArchiveWorkspace`.

4. **Test claims that key registrations are locked.** These registrations record which AWS KMS key ARNs the organization has registered as customer-managed encryption keys. `RegisterKey` and `DisableKey` slip past denies on `Create*`, `Update*` and `Delete*`. Locking writes under `/v1/organizations/external_keys` requires denying `RegisterKey`, `UpdateKey` and `DisableKey`.

5. **Trace compliance access through managed policies.** A managed policy containing `List*` includes `ListComplianceActivities`, which reads the organization-wide Activity Feed. The Safety Cases actions, used to review messages flagged by automated safety monitoring, appear only in `AnthropicFullAccess`. A `Deny` on `Get*` or `List*` will not take them away from a role with that policy, and an `Allow` on those wildcards will not supply them.